The live progress pane was included in version 1.0.0 of the code-modernization plugin for Claude Code, marked as early access and meant for the terminal. It shows four things: the estate map, the rule review deck, the sign-off dialog and the proof at a glance. The plugin itself helps understand, plan, modernize and prove legacy code, and it is published in anthropics/claude-plugins-official.